# Design note: a prompt-based guard for tool calls in Claude Code

**Goal.** We want a Claude model to judge shell commands before they run, and we want Claude to recover from a rejection rather than halt. The mechanism is a `type: "prompt"` hook, which returns `"ok": true` or `"ok": false` with a `reason`.

**Event choice.** On `PreToolUse`, a false verdict denies the call. By default it also ends the turn and prints the `reason` in chat as a warning line. Setting `continueOnBlock: true` delivers the `reason` to Claude as the tool error, so the turn goes on:

```json
{
  "hooks": {
    "PreToolUse": [
      {
        "matcher": "Bash",
        "hooks": [
          {
            "type": "prompt",
            "prompt": "If this command looks destructive, respond with {\"ok\": false, \"reason\": \"why it is risky\"}.",
            "continueOnBlock": true
          }
        ]
      }
    ]
  }
}
```

`PostToolUse` has the same turn-ending default and accepts the same flag. We ruled out `PostToolBatch`, `UserPromptSubmit` and `UserPromptExpansion`, where a false verdict ends the turn and surfaces the `reason` as a warning line.

**What approval means.** A true verdict leaves Claude Code handling the command exactly as it would without the hook, so users still see permission prompts.

**Packaging.** Beyond settings files, three shareable homes exist. A plugin's `hooks/hooks.json` ships with the plugin and is active when the plugin is enabled. A subagent's frontmatter is active only while that subagent is running, which is too narrow for this guard. A skill's frontmatter keeps the hook inside the skill file. We chose the plugin, since several projects need the guard.